`logprobs`, `service_tier` and `system_fingerprint` are always empty in responses from the Claude API's OpenAI SDK compatibility layer, which Anthropic provides so that an official OpenAI SDK can be used to test Claude models. Two of these names also exist as request fields: `logprobs` and `service_tier` are ignored when sent. Setting them in a request therefore does not cause the matching response fields to be filled.